**Spend alerts and the credit expiry note**

Spend alerts in Claude for Government come as a banner and as an email. Release 2026.11.10.1 changed both to say how much credit is left, where they used to say how much was used. The same release added a note beside the credit balance on an organization's **Billing** and **Analytics** pages. From 30 days before credit expires, the note says how much expires and when.